**One of my Square payouts hit the bank the same day as the sale. I thought that could happen with certain accounts, so it's not necessarily an error for month-end reconciliation, right?**

That's right. The settlements reference in the month-end-prep skill, part of Anthropic's Small Business plugin, gives the next business day as the default for when Square funds arrive. It also covers same-day payouts: if the user has Square Instant Transfer, funds may arrive on the transaction date itself. The wording is "may arrive," so the reference treats same-day arrival as a possibility for those users and not a certainty. The date the funds landed in the bank account is recorded in the payout's `arrived_at` field.